**`startDirectory` in `sshConfigs` (Claude Desktop, third-party deployments)**

`startDirectory` was added to `sshConfigs` entries in Claude Desktop v20.12914.0, released on 2026-12-31, for third-party (3P) deployments. It named the folder on the SSH host where new Code sessions start. The value had to begin with `/` or `~/`, so `/srv/app` and `~/work` have an accepted form, while `work` on its own does not.